A nightly reporting job at an insurance-software vendor fires many parallel requests to list resources on its self-hosted Claude Managed Agents server, asking for big pages to finish sooner. At busy times, some requests hang for about a minute and then fail with `529`. The job retries instantly and fails again.

This is how a self-hosted server handles list requests under load. It holds the request for up to 60 seconds and then returns a `529` error.

The response carries a `retry-after-ms` header, and the job should wait for that time before retrying. The developer can also cut the load that causes the timeouts by requesting smaller pages or by sending fewer requests at once. A cap on parallel list calls and a smaller page size apply both measures.